Making setup easy is Anthropic's advice to an organization rolling out Claude Code for the first time. The case offered in support, in the December 17, 2026 article "The path to an AI-native SDLC", involved 1,370 engineers. They received Claude Code through a zero-configuration setup, and it worked immediately on each developer's machine. The company behind that deployment was Stripe.